Microsoft Foundry (hosted on Azure) has classifier refusals, the responses returned when a safety check declines a request, available in the Messages API on five models only. They are Claude Opus 5.5, Claude Opus 5, Claude Sonnet 5.6, Claude Sonnet 5.5 and Claude Haiku 5.5. Compared with Microsoft Foundry (hosted on Anthropic), the Azure-hosted list lacks Claude Opus 5.6 and every Claude Fable and Claude Mythos model.